Batch processing and compaction on demand can't be used with async tools on the Claude Messages API, the feature in which a slow custom tool call is answered with `status: "running"` and completed later. Five other features aren't ruled out in the same way but have limits when combined with async tools: the `thread` field, server tools, the MCP connector, programmatic tool calling and server-side fallback.